The DrugBank plugin for Claude has one stated access condition: the user needs an active Biopharma OS account. Biopharma OS is DrugBank's biopharma intelligence product, and the plugin connects Claude to it. Organizations and users who are already Biopharma OS customers can connect directly, and the Claude marketplace listing says they need no additional purchase to do so.